**Q: I'm not an engineer, and I heard Ramp built something so people like me can use coding agents too. What is it?**

That tool is Glass, an internal system at Ramp. Staff Software Engineer Austin Ray described it in Anthropic's "Office Hours with Boris Cherny" interview titled "Building for the model that doesn't exist yet." He called Glass "the home base for our non-technical folks," the place where they interact with the coding agent on a daily basis.

Ray said Ramp has believed since the beginning that everybody should have access to this power, but added, "you got to meet people where they are." In his account, non-technical staff don't want to be looking at code, technical detail will not help them go faster, and some things need to be set up ahead of time.